Developers who ask how to switch on marking of AI-generated text in the Claude API will find that their requests can stay as written, because supported Claude models produce text that already carries the mark. The exception involves something to remove. If a request to Claude Opus 4.6, Claude Sonnet 4.6, Claude Opus 4.5, Claude Sonnet 4.5, Claude Haiku 4.5, or Claude Opus 3 (available on request) includes a non-default `temperature`, `top_p`, or `top_k`, the reply might be unmarked. This marking is Anthropic's text watermark.